**We upgrade our per-user SSH client every few months, and its folder name includes the version. Anything to watch for with Claude Desktop?**

Two things matter on Windows devices where `sshClientPath` names an OpenSSH client under `%LOCALAPPDATA%\` (Claude Desktop 4.4212.0 or later).

First, because the folder name contains a version number, change the path in machine policy and in the bootstrap response together at each upgrade. Claude Desktop accepts the path from a bootstrap response only when machine policy has the same value, character for character.

Second, whenever you change or remove the path, have users quit and reopen Claude Desktop. A running app can keep using the old client for its SSH remote sessions.